**For defect search, what does Claude Fable 5.2 solo buy over Opus or a subagent setup?**

Higher scores at higher cost. On Anthropic's internal defect-search benchmark, which covers work larger than one context window, Claude Fable 5.2 ran alone at effort levels from `low` to `high`. Against Claude Opus 5.5 alone at `high`, it gained 1.6 to 5.9 points and cost 1.5 to 2.4 times as much. Against the configuration with Claude Sonnet 5.5 subagents, the gain was 3.2 to 7.5 points at 2.2 to 3.4 times the cost.

Whether those points justify the spend depends on your tasks, so plot score against cost on your own workload.